The rule for checking Claude's financial analysis is to match verification effort to the cost of being wrong. A variable name in the downloadable model can pass on a skim. A claim that changes the valuation needs to be traced back to the document it came from, for example by opening the 10-K to the page Claude cited and confirming that the disclosure says what the research memo reports.